**I'm making a Unity app with my own video layout, and I need the scene and the buttons to stay in step with what happens in the Zoom session. Am I right that this is what the Zoom plugin's Unity skill is meant for?**

That's right. The `zoom-video-sdk-unity` skill, part of the partner-built Zoom plugin for Claude in the anthropics/knowledge-work-plugins repository, names two uses in its description. One is building custom Unity-based video session experiences. The other is mapping Unity scene and UI state to Zoom Video SDK events, which matches your need to tie the scene and buttons to the session. The description reads: "Use when building custom Unity-based video session experiences and mapping Unity scene/UI state to Video SDK events."